**Three kinds of unreliable name, compared**

Names in a workspace can distort an attribution count. The roi-attribution skill in the Common Room plugin warns Claude about three kinds and prescribes a different remedy for each.

| Name | Hazard | Remedy |
| --- | --- | --- |
| Opportunity stage | Labels drift over time | Enumerate the values, including in an older window |
| Segment | Near-duplicates are common | Ask, or state the one used |
| Destination | Not every destination is a sequence | Count sequences only, unless told otherwise |

Stages change their wording, as when "7 - Closed Won" turns into "Closed Won". Claude narrows to the opportunity type the user means, a step that matters because renewals make up most of the records in most workspaces. It reads a list of up to 50 opportunities created in the last 6 months, surfaces the remainder with `stringListFilter none [stages seen so far]` until the result is empty, and repeats once for an older period. Each candidate is then checked with `stringListFilter any [value]`, properties `["recordCount"]` and `limit` 1, where `total` holds the count.

Segments matter because the skill equates a play with a segment. The lookup uses `list_objects`, objectType `Segment`, and a `stringFilter` on `segmentName` with `like`, which can return several similar names.

Destinations are revealed by querying `actions` by `["sepDestination"]` with `repMetrics: ["recordsAddedToSep"]`. The pattern `addTo…Sequence` marks a sequence. The patterns `exportTo…` and `create…Prospect` mark CRM or record creation, which frequently accompanies the sequence.